### `billing_policy` in the Anthropic PHP SDK

`billing_policy` is a request parameter that the Anthropic PHP SDK began supporting, in beta, with version 1.10.0 on 2026-11-17. Several billing errors came in the same release: `contract_spend_limit_reached` on messages, `user_profile_billing_not_authorized`, and error codes for linked billing refusals. Version 1.10.0 also added webhook events for external key failure and for external key recovery.